**Preconditions for CA revocation**

Revocation of a certificate authority (CA) on a Claude Enterprise MCP tunnel has two preconditions. No CA replacement may be under way, and each install must pass a tool call test on the CA that stays. The test is waived for an install whose CA is revoked or expired and for one that serves no requests. The waiver doesn't shorten the list of CAs in use: that install's CA remains on it. Research preview tunnels require release 3.0.0 or later.